To book courts, a tennis club's scheduling agent calls the club's reservation function. Requests made while the connection was down never reach the app, because its reconnect code only opens a new stream.

A Claude Managed Agents event stream sends only new events. For sessions with async tools (created with `async_tools={"type": "enabled"}`), a Python client fills the gap on every connection, in a fixed order. It opens the stream, lists the history and keeps events that have `processed_at`, records all results found there, and then handles history and stream as one sequence.

```python
with client.beta.sessions.events.stream(session.id) as stream:
    history = [e for e in client.beta.sessions.events.list(session.id) if e.processed_at]
    for event in history:
        note_result(event)
    if any(handle(event) for event in itertools.chain(history, stream)):
        return
```

`note_result` marks calls that already have a result. `handle` skips event IDs already in a `seen` set and returns True when the turn is over.